**`expiresAt` and `configRecheckIntervalMinutes` in Claude Desktop**

`expiresAt` and `configRecheckIntervalMinutes` govern how Claude Desktop refreshes configuration from a bootstrap server, the organization's self-hosted endpoint for per-user settings. The app caches the response in memory until the response's `expiresAt`, or for 1 hour by default. `configRecheckIntervalMinutes` sets how often the app re-checks in the background: 10 minutes by default, with 2 to 30 allowed. The re-check is a conditional request, so an unchanged configuration costs the server a `304`.